A recruiter keeps a spreadsheet of candidates and their hiring stages. His manager has asked for a picture of how many people sit at each stage. He knows what the chart should look like and would prefer to explain it in words.

If his tracker is in Claude Sheets, custom visuals let him do that. Claude Sheets is the spreadsheet with tabs and formulas that Claude builds from a request in a chat, and custom visuals are one of the features Anthropic announced with its general availability. The Claude changelog sums them up as: "Describe a chart, and get it right on the grid."

The recruiter describes the chart he wants, for example a stacked bar chart of candidates by stage. The chart then appears on the spreadsheet grid itself, in the tracker that he and his team keep editing.